**Your permission screen appears whichever option you click**

Landing on your own permission screen from both choices in Claude's connector sign-up dialog box (beta) can simply mean that the browser has a logged-in session with your product. Sign out of the product and repeat the connection before touching any code. Next, see whether your authorization URL sets its own hint value. Only after those two checks should you examine whether your server reads the parameter at all, in the code that handles `idp_hint`.